# Interceptors in the Model Context Protocol: The Problem and the Planned Primitive

The Model Context Protocol (MCP) has an Interceptors Working Group whose mission is to standardize how context operations are intercepted, validated, and transformed at key points in the agentic lifecycle. A context operation is any operation that shapes an agent's context, such as a tool invocation or access to a resource.

## Why the group was formed

Cross-cutting concerns are needs that apply across many operations instead of belonging to one of them. The ecosystem has been handling them with a sprawling mix of sidecars, proxies, and gateways. These components are largely non-reusable and non-interoperable, and the working group describes the result as an M × N integration problem.

## Two types of interceptor

The group's initial charter, dated 2026-04-21, plans interceptors as a new MCP primitive with two types:

- A **validator** inspects and returns a pass/fail decision.
- A **mutator** transforms a context payload.

The difference lies in the outcome. One type produces a decision, and the other produces changed content.

## Discovery and deployment

Interceptors are meant to be discovered and invoked through the JSON-RPC patterns that MCP already uses. The plan applies across deployment models, including in-process, sidecar, and remote service.

## Status

The proposal behind this work is SEP-1763, titled "Interceptors". The 2026-04-21 charter listed it as a Draft, so interceptors were a planned primitive on that date and had not been accepted into MCP.